An engineer maintains a logistics planning tool that calls Claude through Amazon Bedrock for some customers and Microsoft Foundry for others. Refused requests get retried on a second model, and he wonders whether he can avoid the repeated caching cost outside the Claude API.

Fallback credit, the Claude Platform feature that lets a refused request be retried on another model without paying to cache the conversation twice, is in beta on both. The full list is the Claude API, Amazon Bedrock, Amazon Bedrock (bedrock-runtime), Claude Platform on AWS, Claude Models on Google Cloud in both its Anthropic managed and Google managed forms, and Microsoft Foundry. Its beta header is `fallback-credit-2026-07-01`.

One platform detail affects his design. Amazon Bedrock and Claude Models on Google Cloud (Google managed) have no workspaces, so there the credit token, which a refusal carries and a retry redeems, is bound to his caller identity.